**When one agent is carrying too much**

Loading a single agent with every capability has an alternative in Claude Managed Agents (beta): send each kind of work to an agent whose system prompt and tools focus on that domain, which is specialization. Independent pieces, like separate files to analyze, can run simultaneously and be synthesized afterward, which is parallelization. A few hard subtasks can go to a more capable agent or an advisor model (no advisors on Amazon Bedrock), which is escalation. Complex work that crosses varied surfaces, or divides into well-scoped tasks serving one goal, is the best fit for this multiagent coordination.